**I'm porting our manual Claude Console procedure for EFS buckets to the Admin API. Any step the Console was doing for me silently?**

Turning off Anthropic Human Review is the one to replicate. With Enterprise Frontier Safeguards (EFS, in beta), saving a workspace with your Cloud Storage bucket in the Console switches that review off, which can take up to 2 hours. An API attach alone doesn't, so add this entry to `inference_data_privacy` in the same request as `safeguards_storage`:

```python
"human_review": {"type": "disabled"},
```

Two values of `error.details.error_code` relate to it. For `human_review_on_with_external_storage`, the fix is the line above. `approval_required` means Anthropic has to approve turning the review off before the request can go through.